A new endpoint needs at least one event type, and each type must be one that organization webhook endpoints accept. This Python call for Claude API organization webhooks (beta) meets both conditions:

```python
client = anthropic.Anthropic()

endpoint = client.beta.organization.webhooks.create(
    url="https://example.com/anthropic-webhooks",
    name="Key events",
    enabled_events=["external_key.failed", "external_key.recovered"],
)
```

With no types listed at creation, the API returns a `400` explaining the problem. With an unaccepted type, the `400` message gives the types that are allowed. Both checks apply to the `enabled_events` field.